During code review for a zoo's animal-feeding schedule agent, a reviewer notices that the login server's metadata mixes two hostnames and flags it as a mistake.

The mix is deliberate. When backend OAuth calls are routed through an MCP tunnel (research preview on Claude Platform) to get past a source-IP allowlist, the authorization server's `/.well-known/oauth-authorization-server` response splits its endpoints:

```json
{
  "issuer": "https://auth.<tunnel-domain>",
  "authorization_endpoint": "https://<your-allowlisted-host>/authorize",
  "token_endpoint": "https://auth.<tunnel-domain>/token",
  "registration_endpoint": "https://auth.<tunnel-domain>/register",
  "code_challenge_methods_supported": ["S256"]
}
```

Exactly one URL, `authorization_endpoint`, stays on the allowlisted host, because the keeper's browser is what requests it. The issuer, token endpoint and registration endpoint use the tunnel host, which is how Anthropic's back end reaches them. The `auth` hostname corresponds to an `auth` entry in the proxy's `routes`.